# Assignment Mechanisms and Tiers in Post-Closing Contract Review

In Anthropic's claude-for-legal repository, the corporate-legal plugin's integration-management skill sorts an acquired company's contracts along two lines. The *assignment mechanism* describes what a contract says about being assigned, and the *tier* sets how the legal team handles it. Each contract receives one of five mechanism values.

| Mechanism | Meaning | Tier |
|---|---|---|
| `consent-required` | An explicit clause prohibits assignment without the counterparty's consent | 1 or 2 |
| `coc-provision` | A change of control clause gives the counterparty a termination or consent right triggered by the deal | 3 |
| `auto-assign` | There is no restriction, or assignment to affiliates or successors is explicitly permitted | 4 |
| `silent` | The contract has no assignment clause | 2 |
| `not_reviewed` | The clause could not be read or located | Flagged for manual review |

A `silent` contract defaults to its governing law. The skill instructs Claude to research the governing-law default for assignment, cite the controlling rule, and flag the contract for attorney review.

One rule outranks the table. If a contract appears in the Required Consents schedule of the purchase agreement (PA), its tier is overridden to 1 whatever its mechanism. Tier 1 contracts have a hard deadline and consent must be obtained, and the `pa_deadline` field of each one is filled in from that schedule.

Tier 2 is for material contracts that restrict assignment but are absent from the Required Consents schedule. For these the skill recommends a timeline of obtaining consent within Day 90, one of the phases of its post-close workplan. Tier 4 covers contracts that assign automatically or under an affiliate or successor provision. They are tracked only, and no outreach to the counterparty is needed.